Dele is a freelance developer with access to several clients' error trackers through one token. He needs to see every project he can reach and then rename one. According to the `sentry-api` skill reference in Anthropic's claude-tag-plugins repository, Sentry's `GET /api/0/projects/` lists all projects the token can access, across organizations. A single project is read, updated or deleted here, with both placeholders being slugs:

```
GET/PUT/DELETE /api/0/projects/{org}/{project}/
```

The PUT body can include fields such as `name`, `slug`, `platform`, `subjectPrefix` and `resolveAge`, so Dele sends `name` for the rename.

Sub-paths of the project give more detail. `keys/` accepts GET and POST for client DSNs, `environments/` lists environments the project has reported, `releases/` lists releases scoped to the project, and `filters/` shows inbound data filters. `users/` lists users seen in error events, with a `query` on email, id, ip or username.